**Programmatic Tool Calling: several calls from one script**

Programmatic Tool Calling (PTC) on the Claude API lets Claude write code that calls tools in the Code Execution environment, and a single script can trigger several tool calls in one API response. The November 2025 Claude Cookbook example showed this with `claude-sonnet-4-6`. Claude's Python script built one task for each of three employee IDs and awaited them together:

```python
exceeded_ids = ['ENG001', 'ENG003', 'ENG007']
budget_tasks = [
    get_custom_budget({'user_id': emp_id})
    for emp_id in exceeded_ids
]
budget_results = await asyncio.gather(*budget_tasks)
```

The resulting message contained three `get_custom_budget` Tool Use blocks, and its stop reason was `tool_use`.